**Could someone slip a script past skill scanning just by naming it `logo.png`?**

In a skill, yes, the scan wouldn't read it. Skill scanning in Claude Desktop on third-party (3P) skips some files because of their file names, for example PNG and JPEG images, PDFs, and dependency lock files such as `package-lock.json`. For a skill, the scan doesn't look at what those files contain, so a script saved as `logo.png` goes unread. Plugins are handled differently: in a plugin, the scan reads an image or a PDF only if the file holds plain text. Uploaded plugins are scanned in Claude Desktop 20.10192.0 or later.